While designing the logging schema for a concert ticketing support agent, a developer lists columns for app name, customer and conversation. A teammate asks how they would ever link an Anthropic staff view to one of those rows.

One more column solves it. Every Messages API response body carries an `id` such as `msg_0ExampleExampleExample`, and the agent should store it next to its internal metadata at request time. Access Transparency, which reports human views through the Compliance API Activity Feed, puts that same value in the `resource_details.id` field of each `anthropic_access` event. When an event arrives, the team joins on it, here using its own table and column names:

```sql
SELECT app_name, customer_id, conversation_id
FROM request_log
WHERE message_id = 'msg_0ExampleExampleExample';
```

The matching row identifies exactly which request was viewed.